A freelance developer helping a nonprofit wants to rename a Workspace, recolor it and add labels straight from her terminal, without setting up a project first.

A single curl command against the Claude API's Update Workspace endpoint, `POST /v1/organizations/workspaces/{workspace_id}`, covers all three. She sets `WORKSPACE_ID` and `ANTHROPIC_API_KEY` in her shell and runs:

```bash
curl https://api.anthropic.com/v1/organizations/workspaces/$WORKSPACE_ID \
    -H 'Content-Type: application/json' \
    -H 'anthropic-version: 2026-10-21' \
    -H "Authorization: Bearer $ANTHROPIC_API_KEY" \
    -d '{"display_color": "#6C5BB9", "name": "Workspace Name", "tags": {"env": "prod", "team": "platform"}}'
```

The Workspace ID goes in the URL, and the key travels as a bearer token in the `Authorization` header. In the JSON body, `display_color` is the hex color shown for the Workspace in the Anthropic Console, `name` is its name, and `tags` holds her key-value labels, whose keys may not begin with `anthropic`. The call returns a `Workspace` object.